# `SettingSource` in the Python Agent SDK

`SettingSource` is a type in the Python Agent SDK (`claude-agent-sdk`) that controls which filesystem-based configuration the SDK loads settings from. It is a literal with three allowed strings:

```python
SettingSource = Literal["user", "project", "local"]
```

An application collects the values it wants into a list and hands that list to the `setting_sources` option of `ClaudeAgentOptions`, the configuration object that `query()` accepts.

```python
from claude_agent_sdk import ClaudeAgentOptions

options = ClaudeAgentOptions(setting_sources=["user", "project"])
```